**Q: What do I change in my tools list so Claude can call my tools from a script?**

That feature is programmatic tool calling in the Messages API. Add the code execution tool to the list, then give each tool the script may call an `allowed_callers` field. The field names the code execution tool at version `code_execution_20260120` or later. In Python, where `MY_TOOL` is one of your existing tool definitions:

```python
TOOLS = [
    {"type": "code_execution_20260120", "name": "code_execution"},
    {**MY_TOOL, "allowed_callers": ["code_execution_20260120"]},
]
```

Two more changes finish the setup: send the container's ID back with the request that returns your tool results, and describe each tool's result shape in its description. As of October 2026, tools marked `strict: true` aren't supported, and Claude Haiku 4.5 doesn't support the feature.